Priya maintains internal tooling for a sales team and is reading through a plugin's files before approving it. She keeps finding words that start with two tildes and wonders whether they are typos or variables that she has to fill in.

They are deliberate placeholders. The Common Room plugin, a partner-built plugin in the anthropics/knowledge-work-plugins GitHub repository, uses `~~category` in its plugin files to stand for whatever tool the user connects in that category. Two such placeholders exist:

```
~~calendar
~~conversation intelligence
```

The first means the user's connected calendar tool, and the second means the user's connected conversation intelligence tool, which supplies a call's transcript and analysis. Because each placeholder names a category, it does not tie a file to one product. `~~calendar` can refer to Google Calendar or to Outlook / Microsoft 365 Calendar, while Common Room itself remains the plugin's primary data source.